**Our MCP server is hosted at a public URL. We want its tools, and we also want its prompt templates. Is the MCP connector enough?**

The prompts tip the decision toward the client-side helpers. The MCP connector (beta), which you use through the `mcp_servers` parameter of the Messages API, fits when two things are true: the Model Context Protocol server is remote and reachable by URL, and tool support is all you need. You meet the first condition but not the second.

The Anthropic SDK's client-side MCP helpers cover the remaining cases: local servers, MCP prompts, MCP resources, or a need for more control over the connection with the base SDK. You run the MCP client yourself, and the helpers convert its objects to Claude API types. If you later need only the hosted server's tools, `mcp_servers` is the right fit.